A school district's IT administrator switched her scheduling assistant so that Claude writes a script to call its tools. On a request needing just two small lookups, nothing got faster, and her server logs still show both calls arriving.

Both observations match how programmatic tool calling works on the Claude API. In this mode the model writes one script that makes the tool calls from a code execution container. It carries a fixed overhead: the container has to start and the model has to write the script. Every tool call the script makes also still goes out to her code and back.

What the feature saves is sampling the model between calls and having it read every result in full. With two small results there is little of that to save, so she should keep direct tool calls for such requests.